**Q: Our reviewers keep finding bugs that should have been caught before a person spent time on the PR. Does Claude Code have something that checks pull requests without anyone asking it to?**

It does, and the integration is called Code Review. Code Review is one of Claude Code's integrations, the features that let Claude work with services outside your codebase, and it reviews every pull request automatically. Nobody on your team has to request a review for each PR.

Its purpose is the one you describe: catching bugs ahead of human review. Your reviewers still look at the pull request, but Code Review is there to surface bugs before they do.